Once a family tree has been assembled from census searches, a genealogy agent written in TypeScript drops its search tools and gains a chart-drawing tool, all inside one loop of the Claude SDK's beta tool runner.

That swap collides with a default. From `@anthropic-ai/sdk` 1.2.0, on platforms that support threads, the runner uses a message thread, the beta Messages API feature that stores a conversation briefly on the server. On a thread, `system` and `tools` can't change between turns.

Two fixes exist. The developer can create a new runner, and with it a new thread, for the charting phase. Alternatively, the original runner can be created with `toolRunner({ ..., thread: false })`.

If the conversation carries over, changed tools invalidate its earlier `thinking` and `redacted_thinking` blocks on models such as Claude Opus 5.6 and Claude Sonnet 5.6. A new thread's create request can then return a 400, so those blocks should be left out.